**Q: Have a webhook endpoint ID. How do I fetch just that one from the Claude API?**

Send a GET request with the ID in the path. The Claude API's beta organization Webhooks API retrieves a single organization webhook endpoint by its ID at this route:

```
GET /v1/organizations/webhooks/{webhook_endpoint_id}
```

Replace `{webhook_endpoint_id}` with the ID you hold. The operation is named Get Organization Webhook Endpoint. It differs from `GET /v1/organizations/webhooks`, which has no ID in the path and lists the organization's webhook endpoints instead of retrieving one. The method matters too, because a POST to the same ID path updates the endpoint and a DELETE removes it.